**Q: I'm on a Claude Team plan with Microsoft Entra ID. A colleague said every Entra setup can hit an email mismatch between SSO and SCIM. Should I be auditing my mappings?**

Not for that problem. The mismatch needs two sources of email: SCIM provisioning, which creates seats from your directory, and single sign-on (SSO), which sends an email at login. It happens when those two pull from different Entra attributes. Team plans don't have SCIM provisioning, so the scenario doesn't apply to them. The organizations that can run into it are those on Claude Enterprise plans and Console organizations, and only when they provision people through SCIM. If your colleague works in one of those, the warning is valid for their setup.